A bookkeeper for a family-run print shop sees that this month's revenue came in 3% under last month's. The owner asks whether that dip is an alarm or ordinary noise.

Under the default thresholds of the business-pulse skill in Anthropic's Small Business plugin, it lands in yellow. The skill rates the revenue trend month over month (MoM), comparing one month with the one before:

- Green at 0% or above, meaning flat or growing
- Yellow from -5% to 0%
- Red below -5%

A 3% fall sits inside the yellow band, while a 7% fall would be red. A month with no change at all still counts as green.

These cutoffs belong to the Cash & Finance part of the skill's thresholds.md file, and they are defaults that the shop's owner can edit to match real targets.